**`params` as the editable starting point for a new message thread**

`params` on the SDK message thread helper provides the starting values for a new message thread, the beta feature that keeps a Messages API conversation on the server. Starting from it uploads the complete conversation again in a create request, just as `fork` does. The difference is control over `messages`: code can delete `thinking` and `redacted_thinking` blocks before creating the thread, whereas a fork keeps them. That matters when `system` or `tools` change on models such as Claude Opus 5.6 or Claude Haiku 5.5, where leftover blocks become invalid and can cause a 400.